Requests, tasks, documents, companies, people and teams are the records Claude can look up for a legal team member, and it sees only those that this person already has visibility into. This read access comes from the Sandstone connector on the Claude marketplace, which links Claude to Sandstone's system for legal departments. Connecting it does not show Claude more than the user can see.